A freelance developer who runs a nightly batch job against the Claude API keeps the same secret string in a configuration file for months at a time. She wonders whether her job could prove who it is some other way, without a fixed credential sitting there.

Workload Identity Federation, abbreviated WIF, is the feature that addresses this. It lets a workload authenticate to the Claude API without static keys. In place of a long-lived API key, the job uses short-lived tokens issued by her own identity provider, the system that already vouches for her workloads. Anthropic lists Workload Identity Federation for the API account type. To adopt it, she sets up issuers and federation rules in the Claude Console, and the SDKs take care of exchanging and refreshing the tokens.